An IT operations manager at a university has three people on her team and a request to add policy enforcement to the Claude products that staff use. She is sketching an estimate with one integration project for chat, another for Claude Code and a third for Claude Cowork, each with its own software agent to install and maintain.

Inference hooks changes that estimate. According to Anthropic, which announced the feature in beta for Claude Enterprise customers on August 5, 2026, inference hooks provides a single enforcement layer that covers every Claude Enterprise surface without separate integration work or an agent per product. She would turn it on once at the organization level and point it at the university's data loss prevention (DLP) server, which decides whether to allow or block content before it reaches Claude.